Before deleting an end customer's user profile on Claude Platform, you have to locate and archive the workspaces it's attached to. With admin access, request your workspace list from the Admin API and go through every page. Users of Claude Platform on AWS need a listing for every AWS account and region they work in. A workspace is a match when the profile's ID appears in its `user_profile_id` field.